**Q: My web search test with Claude answered straight away, but my `get_weather` test stopped halfway. Why do they behave so differently?**

The two tools are of different kinds. Web search is a server tool in the Claude API: Claude runs the search on Anthropic's infrastructure, and the cited results arrive in the same response as your request.

`get_weather` is a client tool, a function your application owns. The first response can only ask for it, through a `tool_use` block. Your code then does the lookup and makes a second request carrying the output in a `tool_result` block, and only then can Claude reply with the answer.

One exception applies to the server side: results aren't seen directly when Claude calls the server tool in the same group of parallel tool calls as one of your client tools.